Two symptoms on a self-hosted Claude Managed Agents server trace back to environments, and only one of them is loud. The loud one is a `400` error, returned when a client tries to create a cloud environment. The quiet one is a session that began fine and then stalls with no error, because it reached a call that needs a worker and none was polling. The remedy for both is a `self_hosted` environment with deployed workers, with one worker always polling each environment for work.